Minutes after a colleague creates a new organization-wide notification endpoint, Tomás, on call that evening, sees requests arriving at the receiving server. Nobody has set up signature checking yet, and he wonders whether something is misconfigured.

This is expected behavior for `anthropic_beta_organization_webhook` in the Anthropic Terraform provider. Deliveries can begin the moment the endpoint is created. The signing secret, however, isn't kept by Terraform and has to be fetched afterwards. Until someone regenerates it and stores the returned value, the receiver has no way to verify those deliveries. To close the gap, Tomás calls the API with the resource's `id`:

```
POST /v1/organizations/webhooks/{webhook_endpoint_id}/regenerate_signing_secret
```

After he stores the value this returns on the receiving side, the server can verify signatures.